Before wiring Claude into a bakery's pre-order system, where the owner must approve each change, a developer wants the smallest Go skeleton that works and a clear list of dependencies.

A manual tool loop on the Claude API suits approval steps, and it needs only `github.com/anthropics/anthropic-sdk-go/v2` plus the standard library (`context`, `encoding/json`, `fmt`, `log`). Build the client, the tools and the opening message once, ahead of the loop. Each pass then calls `client.Messages.New` with the model, token limit, history and tools:

```go
client := anthropic.NewClient()
tools := []anthropic.ToolUnionParam{{OfTool: &addTool}} // addTool is an anthropic.ToolParam
messages := []anthropic.MessageParam{
    anthropic.NewUserMessage(anthropic.NewTextBlock("What is 2 + 3?")),
}
for {
    resp, err := client.Messages.New(context.Background(), anthropic.MessageNewParams{
        Model:     "claude-opus-5-6",
        MaxTokens: 16000,
        Messages:  messages,
        Tools:     tools,
    })
    if err != nil {
        log.Fatal(err)
    }
    messages = append(messages, resp.ToParam())
    // check resp.StopReason, run tools, append results or break
}
```

Only `messages` grows between passes; the same `tools` slice goes out every time.